Two features are planned for the next release of a recipe-costing tool for caterers. Chefs should be able to enter with their Claude account, and owners should be able to connect their Claude organization for billing. The developer was about to design both controls from scratch.

Claude Platform OAuth, which is in beta, already defines a Claude button for each purpose. One is the sign-in button, for signing in with Claude. The other is the Linked billing button. Anthropic documents the words, HTML, CSS, colors, sizes and logo of both, and the two buttons have the same design. The developer can take the sample HTML and the button CSS, then point each `href` at a route on the tool's own back end.

As prerelease software, Claude Platform OAuth might not be suitable for production use, and its endpoints, parameters and behavior can change during the beta.